During long inventory audits, Samuel's warehouse agent makes dozens of lookups, and old results pile up until the session runs short of room. He wants the outdated lookups gone without wiping the conversation with the warehouse manager.

Anthropic's guide "Building Effective AI Agents" recommends context editing as one context management strategy. Context editing automatically clears stale tool calls and their results when an agent approaches its token limits, while keeping the conversation flow intact. A tool call is a request the agent makes to an outside function, such as Samuel's stock lookup. The guide raises this in its discussion of hierarchical multi-agent systems, where an orchestrator agent's context can grow too complex to manage and overflow. With context editing, Samuel's old lookups would be cleared as space runs low, and the exchange with the manager would continue.